Claude Code and the Claude in Chrome browser extension, which is available on paid plans, work together in a build-test-verify workflow. The developer builds with Claude Code in the terminal and deploys to a URL that Claude can reach. The extension is then used to test and verify the result in the browser. For debugging, Claude reads console errors, network requests, and DOM state directly. The integration is especially useful for live debugging, automated testing, and design verification, meaning a comparison of Figma mocks with the built output.